`brand-review` is a skill in the Marketing plugin, which Anthropic keeps in its GitHub repository anthropics/knowledge-work-plugins. The skill reviews marketing content against three references: a brand voice, a style guide and a set of messaging pillars, meaning the key themes a brand communicates consistently. Its description says that deviations are flagged by severity and that each comes with a specific before/after fix. The skill's instructions are in the file `marketing/skills/brand-review/SKILL.md`.